**If Claude Code can't finish its domain safety lookup, surely it just goes ahead and loads the page anyway?**

No, it stops. Claude Code's WebFetch tool checks each URL's hostname against Anthropic's domain safety blocklist by sending it to `api.anthropic.com` before fetching. If that check can't complete, WebFetch has no confirmation that the domain is safe, so the page isn't fetched. The tool result carries one of two messages in place of the content:

- `The safety check for domain example.com is rate-limited`, when the check endpoint answered with HTTP `429`
- `Unable to verify if domain example.com is safe to fetch`, when the check request failed, timed out, or got another error status

Before v2.1.285, rate-limited checks were reported with the `Unable to verify` message too.